Five tools make up the toolset that lets Claude work with studies, response data and analysis held in Listen Labs. Their names are `search_across_studies`, `get_study_analysis`, `get_response`, `get_study_responses` and `list_studies`. All five belong to the plugin called Listen Labs, whose entry in the Claude marketplace lists them under the heading "Tools."